**Q: If I give Claude an analyst persona in a RAG bot, like the MongoDB cookbook does, I figure it just pitches a stock with no caveats. Is that what the example shows?**

The example shows a balanced answer. The Claude Cookbook's Python tutorial "How to build a RAG system using Claude and MongoDB" (March 6, 2024) calls `claude-opus-5-5` with a system prompt, the instruction that sets the role, casting it as a venture capital tech analyst. In the sample output, Claude adopts that role ("As a venture capital tech analyst") and gives three reasons to consider Alibaba: a respected investor's endorsement, strong market position and growth potential. Three risks follow: regulatory risks, competition and geopolitical tensions. It also cautions that the information "is based on limited data points".